**Covering every origin of a cap**

Ingrid is building an admin screen that prints where each employee's Claude spending cap comes from. Her switch statement knows only "person" and "company", and other values fall through to an error.

In List Effective Spend Limits (`GET /v1/organizations/spend_limits/effective`, Claude API), a row's `scope` and `source` fields each take one of seven scope types. `source` names the scope the limit was inherited from.

| `type` | Extra field |
|---|---|
| `user` | `user_id` |
| `seat_tier` | `seat_tier` |
| `rbac_group` | `rbac_group_id` |
| `organization_service` | `service` |
| `organization` | none |
| `workspace` | `workspace_id` |
| `usage_tier` | none |

The `workspace` type selects one workspace of a Claude Console organization. It belongs to the response's type definition, although the endpoint itself supports Claude Enterprise organizations only and not Claude Console organizations. A switch with seven branches matches the full definition.